Human coaches at Wondr Health learn about risky AI coaching conversations through Zendesk tickets that are generated automatically, each carrying a risk level and a full summary of the conversation, with coach follow-up gated by severity. A ticket results from a check made on every turn, in which the input and conversation history are examined for clinical risk, off-topic behavior and escalation triggers. The component doing that checking is the parallel safety subagent in Wonda, Wondr's Claude-powered coach.